**Q: Getting "Plugin archive integrity check failed" in Claude Code. Is this the commit pinning that the community catalog does?**

It's a different check. This error appears when a marketplace entry has an `archive` source pinned to a `sha256` digest and the file Claude Code downloaded produces another digest. On a mismatch, Claude Code refuses to install the plugin; it isn't just a warning.

The community catalog's pin works on git history instead. A commit SHA selects which git commit gets checked out, `claude-community` sets one for nearly every entry, and Claude Code won't install a different commit where that pin exists. The `sha256` value verifies a downloaded archive, and the two pins are separate.